**Region pinning with `inference_geo`**

Setting `inference_geo` (`inferenceGeo` in Java and PHP, `InferenceGeo` in C# and Go) lets an agent in self-hosted Claude Managed Agents pin the region where inference runs. It works only when the inference provider is `anthropic`; under any other provider, the server refuses requests that include the field. Agents created earlier behave differently after a move away from `anthropic`: they continue to run and display their region, but the server disregards it with no warning. Verify beforehand that the new provider runs in the pinned region.